On earlier Claude models, a developer could set thinking manually with `budget_tokens`, a mode called extended thinking. Claude Fable 5.2 works differently: the model chooses how much thinking to do, and the developer influences that choice with the effort parameter. The name for this behavior is adaptive thinking. It is the only thinking mode that Claude Fable 5.2 has, and it stays on for every request to that model.